Mei, a mobile developer, added the reason for the latest prompt cache miss to her Claude Code status line, the bar that displays what her script prints from JSON session data. The Node.js script works on some afternoons but throws an error at the start of each session, and sometimes later even though a miss has been counted.

Both failures have the same explanation. The `prompt_cache.last_miss_cause` object, which requires Claude Code v2.1.260 or later, is `null` in two situations: until the session has its first cache miss, and whenever Claude Code couldn't identify a cause for the most recent miss. A `null` therefore doesn't prove that the session is free of misses. Optional chaining makes her script safe, where `data` is the parsed stdin JSON:

```javascript
const causes = data.prompt_cache?.last_miss_cause?.causes || [];
console.log(causes.join(', '));
```